**My coworker describes App Attest as "a restricted Claude API key for mobile apps." Accurate?**

No. On Claude Platform, App Attest is its own authentication option, listed next to API keys, CLI sign-in, and Workload Identity Federation. An app using it ships no API key at all. Each installation proves through Apple's App Attest service that it is a genuine, unmodified build of the registered app, and Anthropic issues the device an access token. That token is scoped to your workspace, expires after 1 hour, and can only send messages and count tokens.

iOS and macOS apps adopt App Attest through the Claude for Foundation Models Swift package, which is in beta and requires the OS 27 betas. It needs a physical device and works only for requests sent to the Claude API at `api.anthropic.com`.